**Checker agents on Q&A, tutoring and support agents (Claude Managed Agents, beta)**

A checker agent is an extra agent that grades or redoes another agent's answer; voters, auditors and additional solvers play the same kind of role. By default none of them belongs on the roster of an agent that takes questions one at a time, such as document Q&A, a tutoring solver or a support agent. That agent works out each answer itself. When a checker is explicitly wanted it can be built, with the understanding that it adds to the cost of every answer.